Dmitri maintains an open-source Model Context Protocol (MCP) client that connects over both HTTP and stdio. Some servers' tool schemas mark parameters to be copied into request headers, and since servers need not do that, he plans to skip the feature.

That plan is only half valid. The marker is `x-mcp-header`, an extension property on a parameter in a tool's `inputSchema`. In MCP revision 2026-07-28, using it is optional for servers, but clients on the Streamable HTTP transport MUST support it. When a tool definition includes the annotation, they MUST mirror the designated values into `Mcp-Param-{name}` HTTP headers, so `"x-mcp-header": "Region"` yields an `Mcp-Param-Region` header.

Clients on other transports, such as stdio, MAY ignore `x-mcp-header` annotations entirely. Dmitri implements mirroring in his Streamable HTTP code and can leave the stdio code unchanged.